Porting a curl call that reads workspace rate limits from Claude Platform on AWS to Google Cloud (Anthropic managed) means replacing the URL and the credentials, yet one line carries over untouched. The value `2026-10-21` is sent in both platforms' example requests for List Workspace Rate Limits. The header holding it is `anthropic-version`, written for curl as `-H 'anthropic-version: 2026-10-21'`.